An executive director wants to thank major supporters personally, but each note takes longer than his calendar allows. Scott Burns, President and CEO of Montgomery County Food Bank, had donor stewardship as a big part of his job, and he built a donor thank-you skill in Claude for Outlook to handle the drafting. He entered three details: the donor's name, the gift amount and the first gift date. Claude then drafted a personalized message in about a minute, which Burns read once and sent. The food bank's Claude customer case study lists this use of Claude skills among its results, saying that they reduced email composition time while still personalizing messaging to key large donors.